Key Dates Coming Up is the closing block of the status report from integration-management, the post-closing M&A skill in Anthropic's claude-for-legal corporate-legal plugin. It lists upcoming milestones and deadlines, including the expiry of rep survival, the survival period for the purchase agreement's representations and warranties. That entry carries a prompt to check for claims:

```
  [date] — Rep survival expires — confirm no pending indemnification claims
```